An IT administrator at a publishing house has a small script that fetches a new gateway token, and he wants Code sessions in Claude Desktop on 3P to stop breaking on staff Macs when the old token expires. The company's corporate launcher starts Claude Code and sets that token. With Claude Desktop 18.35363.0 or later and a gateway address that uses HTTPS, Claude Code can call his script itself.

First, the launcher exports this variable:

```sh
export CLAUDE_CODE_LAUNCHER_RUNS_API_KEY_HELPER=1
```

Second, he sets `apiKeyHelper` in each device's Claude Code managed settings to the script's full path. The command must print a fresh token and nothing else, and it must never prompt, so any status messages or questions have to go. Third, he locks down permissions so that only root can change the command's file, the settings file, and the folders that hold them.